**Allowing Code Mode where the Code sandbox is required**

An administrator of a third-party Claude Desktop deployment may require the Code sandbox and still want people on cloud providers to use the experimental Code Mode. The release of December 17, 2026, v19.39161.1, made that combination possible, with a caveat: the scripts that Claude runs are then not inside the sandbox. The switch for it, off unless changed to `true`, was named `codeModeWithSandboxEnabled`. A second key, `sandbox.allowCodeMode` with the value `true`, was needed in Claude Code's managed settings if those settings demanded a sandbox too.